**The computing environment for the computer use tool**

The computing environment is the first thing to set up when implementing Claude Platform's computer use tool (`computer_toolset_20260801`). It is the display that Claude interacts with through screenshots, mouse actions and keyboard actions. You can either create a virtual display or connect to one that already exists. The setup typically involves Xvfb, short for X Virtual Framebuffer, or similar technology. Because computer use is a client toolset, your application runs every action against this display, in an environment that you control.